A Claude API reply reaches Ruby code as a list of content blocks, so getting at the words means selecting the text blocks. With the Anthropic Ruby SDK the check is `block.type == :text`, where `:text` is a symbol. The list is the `content` of the message that comes back from a call supplying a token limit (`max_tokens`), the conversation (`messages`) and a `model`. That call is `anthropic.messages.create`:

```ruby
anthropic = Anthropic::Client.new
message = anthropic.messages.create(
  model: Anthropic::Model::CLAUDE_OPUS_5_6,
  max_tokens: 1024,
  messages: [{role: "user", content: "Name three rivers."}]
)

message.content.each do |block|
  puts block.text if block.type == :text
end
```